Source hallucinations and formatting issues fell from 10% to 0%, and references per response rose by 20%, after one company adopted Anthropic's Citations feature, according to its CEO. He reported too that elaborate prompt engineering around references was no longer needed and that accuracy improved in complex, multi-stage financial research. The CEO is Tarun Amasa, quoted by Anthropic on June 23, 2025, and the company is Endex, whose Autonomous Agent for financial firms is powered by Claude.